**Q: Finance wants a spreadsheet ranking Claude models by price per million tokens so we can pick the cheapest. What column should I add so the ranking means something?**

Add cost per completed task, and rank by that column. On Claude Platform you pay for failed attempts too, so a model with a low token price can end up expensive if it misses often. A more capable model can also finish a task with less work, which can offset much of its per-token premium. Neither effect shows up in a price list.

To fill the column, run each candidate model on a sample of your own tasks, total the spend across all attempts, including the failures, and divide by the number of tasks completed.